The evaluation suite in the Claude Cookbook RAG guide (July 2, 2024) measures two things separately: the retrieval pipeline and the end-to-end performance of the Retrieval Augmented Generation system. Anthropic describes the suite as robust and as going beyond "vibes"-based evals. The guide builds it after the basic RAG system and before the advanced techniques.